**One tab too few**

No message gets an answer from the warranty-claims sorter, however short the prompt. Earlier, its developer closed some terminal tabs and relaunched his self-hosted Claude Managed Agents Docker Compose stack, a development setup, from the tab where he had been chatting through the `ant` CLI.

That tab contains this setting, which points `ant` at the local server:

```bash
export ANTHROPIC_BASE_URL=http://127.0.0.1:8400
```

When `docker compose up` runs there, Compose hands the variable to the server. The server then directs the calls meant for the Claude API to its own address, so every turn fails. The readiness check may also stay `degraded`.

He switches to a terminal where `ANTHROPIC_BASE_URL` isn't set and runs:

```bash
docker compose up -d
```

If the variable was never set where the stack started, this isn't the cause, and `docker compose logs -f cma-server` shows what failed.